**`tools/list` and `tools/call`: the MCP tool message flow**

`tools/list` and `tools/call` are the two requests at the core of tool use in the Model Context Protocol (MCP), specification 2026-07-28. The client sends `tools/list` to the server for discovery and receives the list of tools. The language model (LLM) then selects the tool to use and tells the client. Next, the client sends `tools/call` to the server, which returns a tool result. In the last step, the client hands that result to the LLM to process.